Testing a new authorization server from a direct message with `@Claude` won't work. A direct message is a personal session in Claude Tag, tied to one person's account, while the connection needs an agent session, for example a Slack channel. Move the test to a channel the connection covers and open a new thread there. This restriction isn't specific to authorization servers: it holds for the whole category they belong to, which Claude Tag calls federated connections.